**Making an accepted MCP connector live in the Claude directory**

Anthropic's acceptance of an MCP connector doesn't put it in the Claude directory. A person with the ability to edit the listing has to select **Publish** in the developer portal first. If the listing is changed ahead of that step, it drops back to draft and gets reviewed again. The status of a connector that is waiting for its developer to publish it is **Approved**.